**Q: Where does the `assistant-ui/` quickstart for Claude Managed Agents store chat history? I assumed it keeps its own database of threads.**

It doesn't keep a separate store. In this project from Anthropic's claude-quickstarts repository, Managed Agents sessions are the thread list and the only state. The sidebar is `sessions.list`, and an old chat is that session's event log replayed through one pure reducer.

The app is a spreadsheet analyst in a browser chat built entirely from assistant-ui primitives. Files attached in the composer are uploaded to the Files API and mounted into the sandbox before the message is sent. Running it takes no third-party credentials.